The feature name `opentelemetry-0_33` has to be typed exactly, with a hyphen and then an underscore in `0_33`. This Cargo feature of the Anthropic Rust SDK (beta) makes the SDK emit a span for each request to the OpenTelemetry tracer provider that your application registers. The `telemetry` entry in the reference at https://docs.rs/anthropic shows the setup.

```bash
cargo add anthropic --features opentelemetry-0_33
```